The comment rules in the anthropic-sdk-rust `CLAUDE.md` start with "Write no comment by default." A comment that is needed stays at a line or two and states a non-obvious why. It never restates the code, narrates its history, records tracked work or notes what another SDK does. Public API does get a doc comment, which is updated when the behavior changes. Documentation goes on the docs site and isn't added to `README.md`, whose only documentation link is the one to that site.